The application sequence for a vendor's link in Anthropic's Verification Portal, the site for applying to Anthropic programs, has four actions in a fixed order:

1. Open the link and sign in to the company's Claude organization.
2. Click **Link profile**, which links that organization to the user profile at the vendor.
3. Open **Enterprise Frontier Safeguards** from the programs offered and start the application.
4. Follow the prompts.

Enterprise Frontier Safeguards (EFS) is in beta. The person applying needs the Organization Admin role, and an individual account can't apply.